/reg-feed-watcher belongs to the Regulatory Legal plugin for Claude Cowork. Running the skill checks regulatory feeds right away and reports what is new since the last check. The results are filtered by the user's materiality threshold, the bar for which changes matter enough to report. A separate skill in the same plugin, /cold-start-interview, learns that threshold.